**Q: My script treats a 404 from the deployment runs list as "bad deployment ID", but I mistyped an ID and got a 200. Is that a bug?**

No, that is the defined behavior. On `GET /v1/deployment_runs` in the Claude API's Managed Agents beta, filtering by a `deployment_id` that doesn't exist returns status 200 with an empty `data` array. An empty list therefore can't tell you whether the ID was wrong or the deployment simply has no matching runs, so your script shouldn't wait for a 404 here.

The parameter itself is optional. Supply it to narrow the list to one deployment, or leave it out to list runs across all deployments in the workspace.

```bash
curl "https://api.anthropic.com/v1/deployment_runs?deployment_id=$DEPLOYMENT_ID" \
    -H 'anthropic-version: 2026-10-21' \
    -H 'anthropic-beta: managed-agents-2026-04-01' \
    -H "Authorization: Bearer $ANTHROPIC_API_KEY"
```